**Q: Where do I put a Claude Code hook? I looked for `~/.claude/settings.json` and it isn't on my machine.**

Create the file yourself if it doesn't exist. A hook, meaning a shell command that Claude Code runs at a specific point in its lifecycle, is defined by adding a `hooks` block to a settings file, and `~/.claude/settings.json` is one such file. Open or create it, then add the `hooks` block with the event you want, such as `Notification`.

Hand-editing JSON is optional. In the Claude Code CLI you can describe the behavior you want, for example a desktop alert whenever Claude is waiting for you, and ask Claude to write the hook.